Workload Identity Federation is the basis of programmatic access, the recommended method for authenticating to the Tunnels API with MCP tunnels on Claude Platform (research preview). You configure it when creating the tunnel. The tunnel stack in your network then mints short-lived API tokens from your identity provider, fetches the tunnel token, and generates and registers a certificate authority (CA) certificate automatically. Setup requires permission to manage federation rules, a registered OIDC issuer, and a federation rule with the `workspace:manage_tunnels` scope.